The developer of an event-ticket monitor wrapped each browser action in an exception handler, expecting failures to be thrown. A failed click never reached the handler, and the loop carried on. In the browser toolset class on Claude Platform (beta, Python and TypeScript SDKs), a `ToolError` or ordinary exception from a driver's action method becomes an error result. A loop written without the SDK's tool runner therefore spots failure by reading the result's `is_error` field. Here `browser` is the toolset instance and `call` is a `tool_use` block.

```python
result = browser.tool_result(call)
failed = bool(result.get("is_error"))
```

```typescript
const result = await browser.toolResult(call);
failed = result.is_error === true;
```

Once `failed` is true, the turn's later calls are answered without being run, because the browser use tool requires stopping at the first failure. `ToolsetUsageError` is different: it reaches the caller uncaught.